Manual fraud review used to be a dependable safeguard for financial institutions, but according to an Anthropic case study it now produces bottlenecks that hold back growth and customer satisfaction. The same account says that fraud tactics are becoming more sophisticated while digital transactions surge. Emerging fintechs and digital-first banks are where the difficulty stood out most to Inscribe, the company that took on this problem with AI Risk Agents powered by Claude.